Rodrigue Schäfer, Vice President of Platform at Delivery Hero, named a 2026 target for Herogen, the company's autonomous software delivery agent. "Every fifth pull request that's merged, we want that to be done by Herogen in 2026," he said. A pull request is a proposed code change submitted for review. Schäfer added: "It's a very ambitious target, but we're betting on the improvement in LLMs, especially in Claude, to help us with that."